During a long incident investigation, a site reliability engineer keeps one Claude Code conversation running in the terminal. He often steps away for more than an hour, and he prefers that Claude Code not summarize the conversation on its own while he is gone.

The behavior he wants to stop is idle compaction. After about 54 minutes idle, Claude Code compacts a conversation of 200K tokens or more, just ahead of the one-hour prompt cache expiry. To switch it off, he sets `"idleCompaction": false` in `settings.json`:

```json
{
  "idleCompaction": false
}
```

The setting needs Claude Code 2.1.290 or later. Turning it off gives up what the feature is for: compacting before the cache expires means that the next message doesn't have to reprocess the whole conversation.